`cost_usd` is an attribute on Cowork's `api_request` OpenTelemetry event, which is logged for each API request to Claude. It holds the estimated cost in USD, and tracking it over time shows usage trends across users and teams. Grouping by `user.account_uuid` or `organization.id` produces per-user or per-team breakdowns. The values are approximations, so the billing dashboard remains the place for official billing data. Cowork monitoring is offered on Team and Enterprise plans.